# Decision guide: using `source.application` and `source.client` in Inference hooks

Frames that Anthropic sends to an Inference hooks AI security server (a feature for Claude Enterprise organizations only) include a `source` object with two fields. The choice between them depends on the question a rule asks.

**Which Claude product is this?** Read `source.application`. Common values are `claude-ai`, `claude-code`, and `cowork`. Connection tests and automatic circuit-breaker recovery checks send `config-test`. The field is an open string, so new values may appear, and an unfamiliar one is not grounds for rejecting the request.

**What kind of app is it used in?** Read `source.client`. One product can have several; Claude Code, for example, can run in a command-line tool or a desktop app.

| Value | App |
| --- | --- |
| `"mobile"` | Phone or tablet app |
| `"desktop"` | Desktop app |
| `"web"` | Browser page, including on a phone |
| `"cli"` | Command-line tool |
| `"ide"` | Code editor extension |
| `null` or absent | Unknown, or none of these |

On prompt frames and tool call frames, the value normally describes the app that sent the user's latest message. On a file frame it describes the app that uploaded the file.

**Is a phone involved?** `source.client` can't settle this. A phone's browser reports `"web"`. A user who controls a session on their computer from a phone can show the computer's value, such as `"cli"`. Any app, mobile included, can show `null` or nothing, as can connection tests, scripts, and scheduled runs. Set a default policy for that case and treat unrecognized values as `null`.

**Is the decision security-critical?** Neither field is enough alone. Both are advisory routing metadata that can depend on what the app says about itself, and Anthropic doesn't verify that report.